`/commercial-legal:review` is the contract review command in the commercial-legal plugin of Anthropic's Claude for Legal. It reviews a vendor agreement, an NDA or a SaaS subscription, and three skills stand behind it: vendor-agreement-review, nda-review and saas-msa-review. A related skill, stakeholder-summary, translates a review into a summary for business stakeholders. Unlike the review, stakeholder-summary has no slash command.